A team may want Jira, ServiceNow or its requirements tool to remain authoritative while Claude drafts specs and plans in Markdown. In that arrangement the Markdown files serve as working copies: a session opens with Claude reading the record, and before that same session ends Claude uses an MCP (Model Context Protocol) connector to write the outcome back. The AI-native SDLC playbook from Claude Academy describes this as the configuration where the legacy system is the truth.